**Namespaced plugin commands in Claude Code**

Namespaced plugin commands are Claude Code slash commands whose Markdown files live in subdirectories of a plugin's `commands/` directory. The subdirectory's name becomes the namespace, and `/help` displays it in the form "(plugin:plugin-name:namespace)". The command-development reference in the plugin-dev plugin illustrates this with a `review` folder and a `deploy` folder, where `commands/review/security.md` shows up as `/security (plugin:plugin-name:review)`.

```
plugin-name/
└── commands/
    ├── review/
    │   ├── security.md    # /security (plugin:plugin-name:review)
    │   └── style.md       # /style (plugin:plugin-name:review)
    └── deploy/
        ├── staging.md     # /staging (plugin:plugin-name:deploy)
        └── prod.md        # /prod (plugin:plugin-name:deploy)
```